# Glossary: the outcomes of an on-demand compaction call

These entries cover on-demand compaction on the Claude API, a beta enabled by the `compact-2026-09-04` header.

**Compaction request.** A request carrying `"compaction": {"type": "summarize"}`. Claude answers it with a summary of the conversation rather than a reply.

**`compaction` block.** The signed block that holds the summary. It exists only if the summarization call finished normally, wrote text and called no tool. A successful response has the `stop_reason` `"compaction"`.

**Missing summary.** Any other ending. The HTTP status is still 200 and `content` is empty, so code reads `stop_reason` first and looks for the block second. The field reports how the summarization call ended.

**`"max_tokens"`.** The output limit cut the summary short. Resend with a higher `max_tokens`. Claude Opus 5.6 writes long summaries and needs at least 16,000.

**`"model_context_window_exceeded"`.** The summarization prompt could not fit. Shorten `instructions` or send fewer messages.

**`"tool_use"`.** A tool call came back where the summary should have been. Resend with `instructions` that forbid tool calls.

**`"end_turn"`.** The call ended without producing text. Carry on with the existing history.

**`"refusal"`.** The request was declined under the safeguards that apply to every request. `stop_details` names the policy category, and the application proceeds unsummarized.

**`usage.iterations`.** The list in which the summarization call is reported. An attempt that yields no summary is billed and appears here too. Its usage is zero when no call could be made.

**Compacting later.** The option that remains open after every outcome above: the application keeps its messages, continues the conversation and sends another compaction request at a later point.